**Q: New to this. What pieces make up an MCP App on the server side? Is it some entirely new kind of MCP object?**

It is built from two existing Model Context Protocol (MCP) primitives, the protocol's basic building blocks, used together. The first is a tool that declares a UI resource in its description. The second is that UI resource itself, which renders data as an interactive HTML interface. This pairing is the core pattern of MCP Apps, the interactive applications that appear inside the chat of an MCP host such as Claude Desktop. The tool points to the interface, and the resource supplies it.